For general-purpose retrieval across many domains, the Claude Cookbooks embeddings guide describes a base, or generalist, model from Voyage AI. The guide credits this model with the best retrieval quality and says that it reaches state-of-the-art performance across domains while staying highly efficient. It was Voyage's latest base embedding model when the guide was written, and its name is `voyage-2`.